**Channel member edits** in Claude Tag (Claude in Slack) has three options. **Inherit** follows the parent scope's setting, where the scopes run from **Slack** to workspace to channel. **Allow** lets members edit channel instructions from the **Configure** link in Claude's reply footer. **Block** stops members from changing the channel instructions, the channel's default model or its **How Claude participates** setting. A chain of scopes that all inherit resolves to **Allow**.